Mira runs a two-person consultancy and is wiring up a small service that listens to her client calls on Zoom. She has a client ID and a client secret for her Zoom app, but she does not know what names to give them in her environment.

The AI integration example for RTMS in the Zoom plugin, part of the anthropics/knowledge-work-plugins repository on GitHub, uses two environment variables for this. RTMS is the Zoom interface through which the example's code receives audio and transcript data from meetings, webinars and Video SDK sessions. The client ID goes in `ZM_RTMS_CLIENT`, and the client secret goes in `ZM_RTMS_SECRET`:

```bash
# Zoom RTMS
ZM_RTMS_CLIENT=your_client_id
ZM_RTMS_SECRET=your_client_secret
```

Mira replaces both placeholders with her own values. These two variables cover only the Zoom side. The example lists keys for AI services such as Deepgram or OpenAI separately.